`StatusCode` and `RequestID` are fields of `*anthropic.Error` in the Claude API Go SDK. The first gives the HTTP status of the response and the second gives the ID of the request. Since every non-2xx response uses this one error type, both fields can be read for any API error, including statuses that fall to a `default` case. With the error unwrapped into `apierr`, they are written `apierr.StatusCode` and `apierr.RequestID`.